**Writing an onboarding doc for my team: how many authentication methods should I list for Claude Platform, and what are they called?**

List four. Anthropic's Authentication guide for Claude Platform sets these side by side:

1. CLI sign-in
2. Workload Identity Federation
3. App Attest
4. API keys

For your onboarding notes, CLI sign-in is the recommended choice for local development. A developer installs the `ant` CLI and runs:

```bash
ant auth login
```

Workload Identity Federation is meant for code running in CI or on a server that has an identity provider. An API key goes in the `ANTHROPIC_API_KEY` environment variable, which the SDK and the CLI read automatically. Add one caution: when that variable is set, the SDK and CLI don't automatically use the credentials from a CLI sign-in.